**Q: I've looked all through Claude Desktop and the web app for the toggle to share my voice recordings. Did they hide it, and is my audio being stored in the meantime?**

The toggle isn't hidden; it doesn't exist on those platforms. At present, only Claude for iOS and Claude for Android let you share voice recordings with Anthropic. Neither the web version nor Claude Desktop shows the setting, and Anthropic keeps no recordings from voice mode or dictation used there.

To share recordings, open the mobile app on a Free, Pro, Max, or Ultra plan. The option is unavailable on Team and Enterprise plans and to organizations with zero data retention (ZDR).